Two separate questions come up around access in the Model Context Protocol (MCP). One is whether the client may access the server, and MCP authorization settles that. The other arises when the server needs sensitive information from the user or authorization for a third-party service on the user's behalf. Proposal SEP-1036, created on 2025-07-22 and kept as a Final historical record, assigns this second case to URL mode elicitation, an out-of-band interaction at a URL the user opens. The proposal describes the two mechanisms as fundamentally different.